**Matching the Secret Token for Zoom webhooks**

A stray space or extra character in a webhook token can leave the app's Secret Token different from Zoom's. The value that Zoom holds is shown in Zoom Marketplace under Features → Team Chat Subscriptions, and the app's copy sits in `.env` as `ZOOM_VERIFICATION_TOKEN`. Zoom's signature reaches the server in the `x-zm-signature` request header, which can be printed while debugging:

```javascript
console.log('Expected token:', process.env.ZOOM_VERIFICATION_TOKEN);
console.log('Signature from Zoom:', req.headers['x-zm-signature']);
```

In the Zoom plugin's Team Chat troubleshooting guide, from Anthropic's knowledge-work-plugins repository, these checks resolve the error "Invalid webhook signature".